# Checklist: leaving Claude Code to work while you are away

These items reflect Claude Code 2.1.325, released on November 13, 2026. They matter for scheduled tasks, `/loop`, background MCP tasks and teammates that run without someone watching.

- [ ] **Pre-approve skills that declare `allowed-tools` or hooks.** The release made scheduled tasks and `/loop` ask before running such a skill. For a skill called `nightly-report`, adding `Skill(nightly-report)` to `permissions.allow` lets it run unattended.

- [ ] **Know where teammates start.** Teammates in tmux and iTerm2, along with new sessions from the agents view opened with ←, were changed to start in the session's folder. The folder where the shell last ran `cd` no longer decides it.

- [ ] **Review `/tasks` for postponed questions.** Pressing Esc on a background MCP task's question was changed to mean "answer later". The MCP server receives nothing, and the question remains in `/tasks`.

- [ ] **Expect prompt suggestions to slow down.** After 8 consecutive turns started by background or scheduled tasks, the terminal's suggestions refresh less often. The lower rate saves usage and lasts until a key is pressed or you come back to the terminal.

- [ ] **Don't treat the scratchpad as storage.** Claude has a temporary scratchpad folder, and it can be cleared. The release changed Claude's instructions so that files you'll want are to be kept out of that folder.